**A starter layout to copy**

A bootcamp student wants to save a set of instructions for Claude Code, give it a name, say what it does, run it only by hand and let it read and search files without permission prompts. He needs to see how those settings look on the page.

A Claude Code skill carries them in YAML frontmatter at the top of `SKILL.md`. This file sets four fields, each on its own line between the `---` markers:

```yaml
---
name: my-skill
description: What this skill does
disable-model-invocation: true
allowed-tools: Read Grep
---

Your skill instructions here...
```

`name` is the command name shown in the `/` menu. `description` says what the skill does. `disable-model-invocation: true` prevents Claude from loading it automatically. `allowed-tools` lists tools Claude can temporarily use without asking permission once the skill is invoked. His Markdown instructions replace the last line.